**An edited conversation stays edited after switching up**

A developer who rewrote an early message might hope that handing the conversation to another Claude model gives it a clean start. On the Claude API it does not, when the receiving model reads the old thinking blocks. Moving from Claude Haiku 5.5 to Claude Opus 5.5 is one such case: the replayed blocks are still tied to the original history, and the rewritten message no longer matches it. The mismatch is caught by the preserved-thinking prefix check, which tests for unchanged prior content and still fails after the upgrade.